# Code review: a customized runner egress rule

The change adapts the example nftables egress rule for a self-hosted Claude Code runner on a Linux VM behind the self-hosted Agent Proxy (public beta). The rule restricts what the runner's user can reach. The team monitors the health port, collects session metrics, and mounts an SMB share.

**Comment 1, `runner` chain.**

```text
ip daddr <monitoring-range> tcp sport 8080 ct direction reply accept
```

Replace the placeholder with the range that reads the health port. If nothing read it from another machine, the line could go. Confirm that health is on `8080` and SSH on `22`, and change those numbers otherwise. Session metrics need their own copy:

```text
ip daddr <monitoring-range> tcp sport 9464 ct direction reply accept
```

**Comment 2, `output` chain.**

```text
drop
ip daddr <smb-server-ip> tcp dport 445 accept
```

The order is reversed. Mounts and tunnels such as SMB, VXLAN, and WireGuard can break under this rule, and each exception belongs above the last `drop`, in place before the rule loads. A tunnel would use `ip daddr <tunnel-peer-ip> udp dport <peer-port> accept`.

**Comment 3, `/etc/systemd/system/claude-runner-egress.service`.**

```ini
[Service]
Type=oneshot
ExecStart=/usr/sbin/nft -f /etc/claude-runner-egress.nft
```

Two lines are missing from the unit that loads the rule at boot ahead of the runner: `RemainAfterExit=yes` and `ExecReload=/usr/sbin/nft -f /etc/claude-runner-egress.nft`. Under `[Unit]`, keep `Before=network-pre.target` and `PartOf=nftables.service`. Then `sudo systemctl enable --now claude-runner-egress` loads it right away and on later boots.

**Comment 4, local services.** The image runs a loopback service that forwards traffic. The rule rejects a resolver on port 53 but permits other local listeners, so that service has to be stopped.